**Porting our federated Claude client from Python to Java, C# and PHP. Option names?**

*`identity_token_provider` isn't autocompleting anywhere else. These services run on AKS and get their tokens from Microsoft Entra ID.*

Each Anthropic SDK spells it differently. For Workload Identity Federation, where a workload trades a token from its identity provider for an Anthropic access token, the option that receives the identity token is:

| SDK language | Name |
|---|---|
| Java | `IdentityTokenConfig` |
| C# | `IdentityTokenProvider` |
| PHP | `identityProvider` |
| Python | `identity_token_provider` |
| TypeScript | `identityTokenProvider` |
| Go | `option.WithFederationTokenProvider()` |
| Rust | `.identity_token()` |

Watch PHP, whose name has no "Token" in it, and the capital letter that separates C# from TypeScript. On AKS with Entra Workload Identity, what you supply through the option is the Entra-issued access token.